**How do I change which client matter the employment-legal plugin is working on?**

Use `switch` with the matter's slug, its lowercase hyphenated name:

```
/employment-legal:matter-workspace switch acme-msa-2026
```

In the employment-legal plugin of Anthropic's claude-for-legal repository, the matter-workspace skill gives Claude three steps for this subcommand. It first confirms that `matters/<slug>/matter.md` exists, and if the file is missing it offers `/employment-legal:matter-workspace new <slug>` instead. Next it edits the `Active matter:` line in the practice-level CLAUDE.md to read `Active matter: <slug>`. Finally it shows you the matter.md summary so you can confirm that you are on the right matter.